**Q: Which frontmatter fields are mandatory in a Claude Code skill? I've been assuming `name` and `description` both are.**

Neither one is. Every frontmatter field in a Claude Code `SKILL.md` is optional. The only recommended field is `description`, because it lets Claude know when to use the skill. This short file follows the recommendation:

```yaml
---
description: API design patterns for this codebase
---

When writing API endpoints:
- Use RESTful naming conventions
```

Leaving out `name` is fine, since it defaults to the skill's directory name. If you omit `description` as well, Claude Code uses the first non-empty line of the Markdown content in its place.